**Q: Reaching for Enter and Escape on every Claude Code prompt is slowing me down. How do I answer with y and n?**

Run `/keybindings` to open `~/.claude/keybindings.json`, then map the two letters in the `Confirmation` context, which applies to permission and confirmation dialogs:

```json
{
  "bindings": [
    {
      "context": "Confirmation",
      "bindings": {
        "y": "confirm:yes",
        "n": "confirm:no"
      }
    }
  ]
}
```

Now `y` confirms and `n` declines. Typing is unaffected: while a text field has focus, both keys still enter ordinary letters. One side effect deserves attention. Dialogs accept and cancel through `confirm:yes` and `confirm:no` even when they don't ask a yes-or-no question, so these letters also act on dialogs that never show them as keys.